# Decision Guide: /ship Was Blocked by a Rule, Policy, or Sandbox

This guide covers Claude Code's `/ship` command on GitLab, Bitbucket, or Azure DevOps. `/ship` opens a merge request or pull request and starts a watch, Claude's continued work on it from your session. `/steward` starts a watch on one that is already open.

When a message begins `/ship didn't commit or push by itself` or `Nothing pushed:`, the words after that opening name the cause. VS Code and the Desktop app begin it with `/ship didn't commit or push anything`. Match those words below.

**`A permission rule or a hook in this session applies`.** Either a permission rule asks about a command such as `git push`, or a hook on shell commands comes from somewhere like managed settings, an agent, or a skill. Does Claude offer to push after the review? Accept, open the request, and type `/steward`. With no offer, push the branch yourself. Some hooks block a watch too.

**`Claude Code's network settings, your organization's policy`.** A setting or policy stops the web API call, such as the host listed in `sandbox.network.deniedDomains` or a managed domain allowlist missing `api.bitbucket.org`. Change a network setting only when whoever set it agrees; otherwise push yourself.

**`Nothing pushed: the sandbox is on`** or **`Claude Code's sandbox is on, and`.** The sandbox blocks your code host or the watch. Take the step in the message, or push yourself.

**`Claude Code's sandbox would stop the watch`** (before v2.1.352). One cause was the sandbox being on outside auto mode. Not in auto mode? Switch to it and run `/ship` again. Already in it? Push the branch yourself and follow checks and comments on the host.

Whenever you retype `/ship` or `/steward`, repeat any base branch that you named, as in `/ship origin/develop`.